A developer maintains a transcription service whose code already handles Claude's Linked billing connections. She now wants people to log in with their Claude account, and she wonders how much of her OAuth code she must rewrite.

Signing in with Claude (in beta) has a lot in common with Linked billing. The two share endpoints, client authentication, token requests, lifetimes, and redirect URI rules, all described in the reference titled "OAuth endpoints and parameters". Those shared parts carry over to her login feature.

The overlap is not total. When the shared reference says one thing and the sign-in rules say another, the sign-in rules govern sign-in requests. For example, a sign-in authorization request leaves out `connection_type`, `connection_auth_target`, and `user_profile_id`, and it asks for sign-in scopes such as `openid email` instead of billing scopes.